**The BigQuery `datasets` endpoints for listing, reading and creating**

`/projects/{p}/datasets` is the BigQuery REST API path for a project's datasets, with `{p}` as the project and `{d}` as a dataset. The bigquery-api skill in claude-tag-plugins says the list call accepts `all` (to include hidden datasets), `filter` (in the form `labels.key:value`), `maxResults` and `pageToken`. Reading one dataset returns `location`, `defaultTableExpirationMs`, `access[]` (its ACLs) and `labels`. Creating one uses `datasetReference`, `location`, `description`, `defaultTableExpirationMs` and `labels`.

```
GET  /projects/{p}/datasets        # list
GET  /projects/{p}/datasets/{d}    # one dataset
POST /projects/{p}/datasets        # create
```